The `mcp-tunnel` Secret stores the certificate authority (CA) and the server certificate on a Helm install of a Claude Enterprise MCP tunnel. When you replace a CA that the setup component created, read both out after setup reruns and confirm that `ca.crt` signed `tls.crt`. The first command overwrites any `ca.crt` in your current directory.

```bash
kubectl -n mcp-tunnel get secret mcp-tunnel -o jsonpath='{.data.ca\.crt}' | base64 -d > ca.crt
kubectl -n mcp-tunnel get secret mcp-tunnel -o jsonpath='{.data.tls\.crt}' | base64 -d |
  openssl verify -no-CApath -no-CAstore -CAfile ca.crt &&
  kubectl -n mcp-tunnel rollout restart deployment/mcp-tunnel &&
  kubectl -n mcp-tunnel rollout status deployment/mcp-tunnel
```

Continue only on `OK`; on any other result, revoke nothing. Substitute your install name if it isn't `mcp-tunnel`.